Daniel, an IT administrator at a university lab, is asked by a developer for credentials so that an internal dashboard can display a message Anthropic sent to the organization. He has several keys on hand and needs to decide which one to supply.

The dashboard will call Get Review Notice in the beta Compliance API of the Claude API: `GET /v1/compliance/review/notices/{notice_id}`. The endpoint reads one review notice, meaning a message from Anthropic to an organization about its review cases or about the whole organization. An Admin API key with the `read:compliance_review_cases` scope can call it, so Daniel checks two things: that the key is an Admin API key, and that it carries that scope.

The key also determines what is visible. If the key can't list a particular notice, the endpoint answers with the same 404 it gives for a notice that doesn't exist.